"Best for skill" is one of the output preferences handled by the report-builder skill in Anthropic's Small Business plugin. When an owner has that preference stored, Claude delivers the report page as the visual artifact, an HTML page in the plugin's house style. The skill's stated reason is that "a report is read on screen and compared week to week."